**One embedding job, two interfaces: the `voyageai` Python package and HTTP**

A developer moving between a Python notebook and a shell script needs to know how the names line up. Both versions below ask Voyage AI's `voyage-4` model to embed two strings, using a model API key from MongoDB Atlas stored in `VOYAGE_API_KEY`. Voyage AI by MongoDB is a third-party provider; Anthropic does not offer an embedding model.

In Python:

```python
import voyageai

vo = voyageai.Client()
texts = ["Sample text 1", "Sample text 2"]
result = vo.embed(texts, model="voyage-4", input_type="document")
```

Through the Atlas Embedding and Reranking API:

```bash
curl https://ai.mongodb.com/v1/embeddings \
  -H "Content-Type: application/json" \
  -H "Authorization: Bearer $VOYAGE_API_KEY" \
  -d '{"input": ["Sample text 1", "Sample text 2"], "model": "voyage-4", "input_type": "document"}'
```

| Concern | Python | HTTP |
| --- | --- | --- |
| Texts | List of strings, first argument | `input` array |
| Model | `model` argument | `model` field |
| Role of the text | `input_type` argument | `input_type` field |
| Key | Handled by the client | `Authorization: Bearer` header |
| Vectors | `result.embeddings` | `embedding` in each `data` item |

The results are packaged differently. Python hands back `result.embeddings`, a list with one vector per input string, and a `voyage-4` vector has 1024 floats at the default dimension. The HTTP response is a JSON object marked `"object": "list"`. Each entry in its `data` array is marked `"object": "embedding"` and carries an `embedding` array of floats along with an `index` (0 and 1 for these two inputs). The top level also names the `model` and reports token usage as `usage.total_tokens`.